Kenji's game studio uses Claude Platform on AWS. He has AWS credentials in his shell, and the curl snippet a friend sent for viewing uploaded files points at `api.anthropic.com` with a bearer key.

On Claude Platform on AWS, List Files (`GET /v1/files`, beta Files API) uses a regional AWS host and a request signed with curl's `--aws-sigv4` option:

```bash
curl https://aws-external-anthropic.$AWS_REGION.api.aws/v1/files \
    -H 'anthropic-version: 2026-10-21' \
    --aws-sigv4 "aws:amz:$AWS_REGION:aws-external-anthropic" \
    --user "$AWS_ACCESS_KEY_ID:$AWS_SECRET_ACCESS_KEY" \
    -H "x-amz-security-token: $AWS_SESSION_TOKEN" \
    -H "anthropic-workspace-id: $ANTHROPIC_AWS_WORKSPACE_ID"
```

The region appears twice, once in the hostname and once in the signing string. `--user` carries the access key ID and secret access key, joined by a colon. The session token goes in the `x-amz-security-token` header, and the workspace ID goes in `anthropic-workspace-id`. Kenji sets those five environment variables and gets back file metadata in a `data` array.